Row 10 placeholders have two exits in the Compliance API's daily Security posture check, where each one substitutes for the missing activity of an attestation that the response shows. The first is replacement: an activity arrives with a `created_at` equal to the placeholder's `attested_at` and takes its place. The second is resolution, reached after two runs in a row without the attestation. Should that attestation show again later, you reopen the same placeholder.